**If I spread plugins over several smaller Claude Tag Bundles, does Claude get to use more than 200 of them?**

No. Splitting doesn't raise the ceiling, because a Claude Tag session loads at most 200 plugins in total, counted across all of its Bundles. Once the session reaches 200, it loads no more.

This is separate from the request limit in the Claude Tag API (beta, available to Claude Enterprise organizations only), where adding a plugin with more than 200 distinct IDs returns `400` with `plugin_limit_exceeded`. Each of your smaller Bundles could pass that check while their combined plugins still exceed what a session loads. Get Bundle Plugins won't reveal the problem, since it doesn't show whether a plugin loads.